**We distribute Claude Desktop ourselves, and honestly half our people ignore the "Relaunch to update" prompt for days. Can the app just restart on its own?**

Yes. In a third-party (3P) deployment where `disableAutoUpdates` is set, you can have Claude Desktop restart itself when nobody clicks **Relaunch to update**. Set `installedUpdateEnforcementEnabled` to `true`. This restart is off by default, so it doesn't happen until you turn it on.

A second key, `installedUpdateEnforcementHours`, controls how long the app waits after finding the newer version. Put these keys in the same place as `disableAutoUpdates`, and add them only after your devices run a version that supports them. On Windows, the restart covers installs from the `.msix` package.